**Q: What what-if tables should I expect in a workbook built with the dcf-model skill, and where are they?**

Anthropic's dcf-model skill, from the anthropics/financial-services repository, tells Claude to build three sensitivity tables at the bottom of the DCF (discounted cash flow) sheet. Each shows how the valuation changes as two assumptions vary. WACC vs Terminal Growth shows how sensitive enterprise value is to the discount rate (WACC, the weighted average cost of capital) and to perpetuity growth. Revenue Growth vs EBIT Margin shows the impact of top-line growth and operating leverage. Beta vs Risk-Free Rate shows sensitivity to the components of the cost of equity.